An inspection lead reads a drawing where a feature control frame references datum B, yet nothing shows which surface datum B is. He wants to know how Claude treats it while modeling the part for a quote.

The rfq-to-quote skill in Claude for Manufacturing separates datums into two kinds. A datum whose feature the drawing identifies is marked `stated`. A datum that the drawing references in a feature control frame without identifying its feature is assigned from the dimension scheme and marked `inferred`.

Datum B falls in the second group. Claude assigns it from the dimension scheme, labels it `inferred`, and raises it, because every inferred datum is a question for Gate 3. That gate is where an estimator reviews the draft geometry estimate and turns it into something hours can be derived from, so the assignment is put in front of a person.